**Requests to run, repeat, review or audit a data workflow**

When a person asks to run, repeat, review or audit a data workflow, the Recipe360 plugin's listing in the Claude marketplace names an item meant for that request. The listing claims that this item produces an identical result every time, on any model, with proof, by running the person's repeatable data workflows (the listing's word for them is recipes) through Recipe360. The item is named recipe360, written in lowercase.